`BUSINESS_RULES.md`, produced by the Code Modernization plugin for Claude Code, should be treated as reviewed output and not as a deterministic build artifact, according to the plugin's README. A model does the extraction, so two runs can find different rules. Rules are cut one per business decision, not one per branch, and their headings always take this form:

```
### RULE-NNN: <name>
```